**I ran my custom tool locally. How do I hand the output back to the Claude Managed Agents session?**

Send a `user.custom_tool_result` event with `client.beta.sessions.events.send`. Its `custom_tool_use_id` must be the ID of the `agent.custom_tool_use` event that asked for the tool, and the output goes in a text content block. In this Python example, `call` is that event, `output` is your tool's string result, and `BETAS` is your beta list for Managed Agents calls:

```python
client.beta.sessions.events.send(
    session.id,
    events=[
        {
            "type": "user.custom_tool_result",
            "custom_tool_use_id": call.id,
            "content": [{"type": "text", "text": output}],
        }
    ],
    betas=BETAS,
)
```

Because `events` is a list, you can collect results for several pending calls and send them in one request. That request starts the agent's next turn.